**What counts as a pull request or commit in Claude Code telemetry?**

*We're on GitLab and open merge requests through an MCP tool. Does Claude Code's PR metric catch those, or only shell commands? And commits?*

They are counted. The OpenTelemetry metric `claude_code.pull_request.count` increases when Claude Code creates either a pull request or a merge request, and the route can be a shell command or an MCP (Model Context Protocol) tool. A GitLab merge request that Claude Code opens through your MCP tool therefore qualifies.

Commits have their own metric, `claude_code.commit.count`, which increases when git commits are created via Claude Code. Both are unitless counts and carry the standard attributes shared by all Claude Code metrics.